# Worked example: a remote hire in a state the company has never hired in

Suppose an HR business partner submits an offer to hiring-review, the offer-letter skill in the employment-legal plugin of Anthropic's claude-for-legal repository. The candidate will work remotely from a state other than the one where headquarters sits. The letter calls the role exempt and includes a non-compete.

**Jurisdiction.** The skill tells Claude to ask where the person will work, so the headquarters state is set aside. For a remote worker the home state or country governs. Had the role been hybrid, the home state would usually still apply, and Claude would check the letter's choice-of-law clause, which may or may not hold up.

**The table lookup.** Claude next checks the jurisdiction table in the plugin's configuration file. In this example the state is missing, which calls for the skill's flag: "First hire in [state]. The jurisdiction table doesn't cover this. Research needed before offer goes out."

**Classification.** The offer should state exempt or non-exempt, and the role should support the label. Three tests apply. Salary basis asks whether pay is a fixed salary regardless of hours. Salary level asks whether pay is above the applicable federal and state thresholds. The duties test asks whether the job actually involves the exempt duties. If this role description does not support those duties, Claude is to flag the mismatch, and the skill gives its reason: "Misclassification is expensive."

**The non-compete.** Before researching the state's rules, Claude is told to apply the company's own restrictive covenant policy. Some companies use covenants selectively, so the first question is whether this hire should receive one at all. Research into the jurisdiction's overlays comes after that.